An administrator's password is needed to update the Claude Duet desktop app when it sits in Applications and the Mac account isn't an administrator. The sequence is "Install Update," then the password, then "Install and Relaunch" if asked. New versions download automatically, and quitting is usually when they install. To look for one immediately, use Check for Updates in the Claude Duet menu. People whose organization manages updates for Claude Duet for Mac should go to their admin, and anyone shown "Can't update on this Mac" should do what the alert says.